**We have Android and iOS apps and want our Zoom Virtual Agent bot inside them. My understanding is that we load it in a web view and wire it up to the app. Do I have that right?**

Yes, that matches the native mobile wrapper scenario in the virtual-agent skill of the Zoom plugin, a partner-built Claude plugin in the anthropics/knowledge-work-plugins repository. The skill recommends three things for Android and iOS.

First, host the campaign URL in a WebView or WKWebView. Second, inject customer context, which it lists as `language`, name and profile fields. Third, route exit and handoff messages into native app state, so that those messages reach the native side of the app that wraps the web view.